**Q: We call Claude through Microsoft Foundry, not directly through Anthropic's API. Can that be under Anthropic's BAA, and does it matter who hosts the model?**

It can, and the host doesn't change the answer. The Claude API through Microsoft Foundry is eligible under Anthropic's Business Associate Agreement (BAA) whether it is Anthropic-hosted or Microsoft-hosted, provided that the HIPAA configuration is enabled. Expect a smaller feature set, though: some features, such as the Compliance API, are not available in Foundry. This eligibility is for the Claude API and doesn't extend to Claude Code through Microsoft Foundry, which is available but not covered under the BAA.